Section 5.4 Screen Failures of the NIH-FDA Phase 2/3 clinical trial protocol template has example text requiring a minimal set of information on screen failures, meaning consented participants who did not meet required criteria at screening. The set includes demography, screen failure details, eligibility criteria and any serious adverse event (SAE). The stated reasons are to ensure transparent reporting, to meet the Consolidated Standards of Reporting Trials (CONSORT) publishing requirements and to respond to queries from regulatory authorities. The template is part of Anthropic's clinical-trial-protocol skill in anthropics/healthcare.